**Managing Claude Platform Resources with the Anthropic Terraform Provider**

Terraform describes infrastructure in configuration files, and a provider is the plugin that connects those files to a particular service. The Anthropic Terraform provider connects them to Claude Platform. Resources that it manages are written as code, so a change to one of them is reviewed, planned and applied in the same workflow that a team already uses for the rest of its infrastructure.

Two tools must be present on the machine: Terraform 1.11 or later, and the `ant` CLI. A third requirement is conditional. Managed Agents resources, such as agents and their environments, can be managed only for an organization that has access to Claude Managed Agents.

A configuration names the provider in a `terraform` block in `main.tf`:

```hcl
terraform {
  required_providers {
    anthropic = {
      source = "anthropics/anthropic"
    }
  }
}
```

Running `terraform init` in that directory fetches the provider from the Terraform Registry. The address deserves care. No address other than `anthropics/anthropic` is official, and a provider executes with access to the user's Anthropic credentials. A provider installed from a different address could therefore read those credentials.

The provider is in beta. While the beta lasts, the resource types and the arguments that they accept can change. A team controls its exposure to this by committing the Terraform lock file, which lets it decide when to take on those changes.